**`auto` tool choice: the trigger conditions**

`{"type": "auto"}` is the default value of the Claude API's `tool_choice` parameter, and it lets the model decide between a tool call and a direct reply. With this setting, a model such as Claude Opus 5.6 calls a tool when two conditions hold together: the request maps to the capability that the tool's description states, and the answer isn't already in context. For stable knowledge, creative tasks, and conversational turns, the model responds directly.